A fitness app writes weekly training plans through the Claude API, and users wait while long plans are generated. The founder is prepared to pay for fast mode, the `speed` request field that gives faster output from the same model at a higher price, and asks whether it is the only option.

Changes that add no cost shorten the same output-writing time by producing fewer output tokens. One is an output shape, a prompt-specified format that stops Claude from narrating. Another is a lower effort level; effort sets how many tokens the model spends on thinking, text and tool calls, and lowering it trades some capability for fewer tokens.

These changes need an eval, a scored set of test tasks, as much as fast mode does. The developer measures what they give on their own and reports that result beside the gain and cost of fast mode.